**`idp_hint=claude`**

`idp_hint=claude` is an extra parameter on the authorization request that Claude sends to an MCP connector's authorization server, the request that asks for access to the person's account. Claude adds it when the person selected **Continue with Claude** in the **How do you want to sign in?** dialog box. It is part of the beta option that lets people sign in to a connector with their Claude account.

```
idp_hint=claude
```